A backend developer building a Model Context Protocol (MCP) server receives signed tokens from an unattended client. He rereads SEP-1046 looking for which fields the token should hold and where to fetch the keys that verify it, and he finds neither.

He has not missed anything. The MCP proposal SEP-1046, created on 2025-07-23, encouraged JWT Assertions as per RFC 7523 for the OAuth client credentials flow, but it left two things unspecified: how to populate the JWT contents, and how to discover the client's JWKS URI, which is used to validate the JWT. Both were left open pending the maturity of other RFCs that can define these profiles. He should check the current MCP specification and its changelog for later requirements. The proposal also allowed client secrets via HTTP Basic authentication as the other option.